An enterprise account manager has two difficult messages to write before Friday. One goes to a buyer who stopped replying months ago, and the other goes to a chief operating officer. The Common Room plugin's compose-outreach skill covers both in the tone table of its formats guide. Re-engagement of a contact who went dark, meaning someone who stopped responding, should be casual and low-pressure. That message is short, acknowledges the gap and makes an easy ask. Executive outreach should be formal, concise and outcome-focused, and it leads with business impact, not product. His note to the silent buyer therefore admits that it has been a while and asks for something small, while his note to the executive opens on a business result instead of a feature.